**A colleague says `effort` and `thinking` are just generation settings with no effect on Claude API prompt caching. True?**

That belief is mistaken. Changing the top-level `thinking` or `effort` setting between requests always invalidates the messages cache, the tier holding your conversation history. The damage can go further depending on the model: where a model renders the thinking configuration ahead of tools and system, those two caches are invalidated as well. The practical rule is to fix thinking and effort settings per route, so that, say, a summarization endpoint always sends the same values, instead of choosing them request by request. Some models also offer a beta, cache-preserving way to change `effort` through a system message inside `messages[]`.